Reference material and tool schemas are two kinds of input that a Claude API application may send again with every request, and a cost profile built from the code examines both. For reference material, the question is whether documentation or a manual is inlined each time. For tools, there are two questions: how many tokens the schemas occupy, and whether every request actually needs every tool. The findings concern input-token hygiene, one of the free-win levers that lower spend without lowering output quality.